**Odd one: Claude Code says `Permission prompt tool returned an invalid result` only for big tool calls. Small ones get approved fine. Any idea?**

Look at whether your tool echoes the input back. When this error comes only with inputs of about 40 KB or more, the tool you passed to `--permission-prompt-tool` should stop copying the input into its answer. Don't put it in `updatedInput`, and don't put it in a deny's `message`.

Reserve `updatedInput` for calls whose input you want to change, and otherwise answer with `{"behavior": "allow"}`. (From v2.1.86 through v2.1.206, an `allow` needed `"updatedInput": {}` to keep the input.) If you do need to change an input that large, raise your prompt tool's output limit.